**Q: Some staff got "Account creation is blocked" after signing in to Claude through Entra, but a friend at another company says their people just ended up in free accounts. Same bug?**

Both can be the same Microsoft Entra ID email mismatch, seen on Enterprise plans and Console organizations using SCIM provisioning. The person authenticates through single sign-on (SSO), but Claude finds no provisioned account with that email. What follows depends on whether organization creation is restricted. With the restriction on, which is the recommended setting, the person sees "Account creation is blocked" and is blocked entirely. With it off, the person bypasses the company's organization and creates, or lands on, a free personal Claude account.